Measurable improvements in development velocity and code quality are what Anthropic's webinar page says one company will report from putting Claude into production for its own users. The company is Lovable, which Anthropic calls a leading app development platform, and its AI Lead, Alexandre Pesant, is a featured speaker. Lovable recounts this real-world implementation in the webinar "Building for production ready use-cases: How Lovable scales with Claude".